While filling in the deployment form in the Microsoft Foundry portal, cloud administrator Wanjiru reaches a choice about versions. She is creating Claude Opus, Sonnet and Haiku deployments for a university research group that will use Claude Code, and letting Azure keep them current looks like less work.

For Claude Code on Microsoft Foundry, she should select a specific model version when creating each Azure deployment rather than "auto-update to latest." This goes with the broader rule to pin specific model versions for every deployment.

The portal choice is one half of the job. Wanjiru also notes the name she gives each deployment, because the researchers set those names in `ANTHROPIC_DEFAULT_OPUS_MODEL`, `ANTHROPIC_DEFAULT_SONNET_MODEL` and `ANTHROPIC_DEFAULT_HAIKU_MODEL`. Without those pins, aliases such as `sonnet` and `opus` resolve to Claude Code's built-in default for Microsoft Foundry, which may not yet be available in the account.